**I figured `.claude/settings.local.json` is my own file, so I put `CLAUDE_CODE_OAUTH_TOKEN` in its `env`. Claude Code doesn't use it. Why?**

Local settings fall under the same restriction as project settings (`.claude/settings.json`). Neither can set the variables for your claude.ai sign-in, such as `CLAUDE_CODE_OAUTH_TOKEN`, `CLAUDE_CODE_OAUTH_REFRESH_TOKEN`, and `CLAUDE_CODE_OAUTH_SCOPES`.

You'd meet the same block with variables that change how Claude Code starts or syncs, for example `CLAUDE_CODE_PROCESS_WRAPPER`, `CLAUDE_CODE_SYNC_SKILLS`, `CLAUDE_CODE_SYNC_PLUGINS`, `CLAUDE_CODE_PLUGIN_CACHE_DIR`, and `CLAUDE_CODE_PLUGIN_SEED_DIR`.

Claude Code drops each of these from project and local files and logs a warning that `claude --debug` reveals. Set them in your shell, user settings (`~/.claude/settings.json`), or managed settings. Values in `env` are plain text and reach every subprocess Claude Code starts.